**`MCP_SANDBOX_PORT` and MCP Apps off loopback**

`MCP_SANDBOX_PORT` sets the port of the sandbox that MCP Apps use in the MCP Inspector, and it defaults to `6275`. The sandbox is a separate listener from the web UI, so when the Inspector is hosted off loopback, expose or forward this port alongside the web port. The browsing address matters too. MCP Apps can't render at a bare IPv6 literal, because a bracketed IPv6 literal isn't a valid Content Security Policy (CSP) host-source. Use a name or an IPv4 address.